A newcomer to Claude Tag can work with Claude in three places: a direct message (DM), a public channel or a private channel. Choosing among them for a given piece of work is a topic of its own, and so is the basic act of tagging Claude. Claude Academy teaches all of these in its "Introduction to Claude Tag" course, grouped under the heading "Get started with Claude Tag".